A data scientist who owns her company's growth metrics already has a full week of forecasting work, and she worries that maintaining an analytics agent will bury her in small repairs. Anthropic's data team designed around that concern. For corrections to its Claude analytics agent, it keeps the fix path deliberately boring: edit a markdown file, merge, auto-sync everywhere. The stated reason is that a domain owner shouldn't spend too much time on the task. In Anthropic's setup, a scheduled agent drafts the one-line change to the reference doc and opens a PR tagged to the owner. On merge, skill changes sync to a plugin marketplace and to cloud-storage blobs, and are served as resources over MCP. The team published this account on June 3, 2026.